An operations analyst at a logistics firm asks Claude for a long quarterly report and wants it stored in the team's shared document library. She wonders whether the final step, getting the file saved, has to wait on Claude reproducing the whole report word by word.

Anthropic's Claude changelog addresses this in an entry titled "Claude now saves files to SharePoint and OneDrive faster." When Claude saves to SharePoint or OneDrive, the Claude app can now supply the file's contents. Claude doesn't have to write them all out, and that is the reason saves finish sooner.

If her library is in SharePoint or OneDrive, the save she asks for is the kind this change covers. Faster file saving is generally available for eligible organizations on Team and Enterprise plans, so her firm needs to be one of those.